**Claude Code greeted me with a startup notice about telemetry variables in this project's settings. Where do I see which ones it means?**

Run `/status` inside the session, or `claude doctor` from your shell. Both show which variables Claude Code ignored and which ones turned telemetry off. They list names only and never print the values.

The notice appears in a local interactive session when a project settings file (`.claude/settings.json`) or local settings file (`.claude/settings.local.json`) sets one of the restricted OpenTelemetry variables in its `env` block, such as `CLAUDE_CODE_ENABLE_TELEMETRY` or `OTEL_EXPORTER_OTLP_ENDPOINT`. Claude Code v2.1.282 or later ignores that group in those files, apart from a few off values. A `-p` run or an Agent SDK session shows no such notice.